The coding-approval gate is `ap-processor`'s own checkpoint, and it holds inside the `restock` skill of Anthropic's Small Business plugin. Nothing is written to the ledger until the owner says yes, and nothing lands as a bill or as a payment. If a code is uncertain on a new vendor, `ap-processor` asks rather than guessing, on the reasoning that "One question now beats a miscoded year." No money moves in `restock` at all. Paying for what arrives is done with `/pay-the-bills`.